**How do I break the Claude usage report down by model, or by two things at once?**

*My request to `/v1/organizations/usage_report/messages` has only dates so far. What's the syntax for a per-model breakdown, and can I add a second dimension?*

Use the `group_by[]` query parameter. On this endpoint of the legacy Usage and Cost API for Claude Console organizations, `group_by[]=model&bucket_width=1d` yields daily usage by model:

```bash
curl "https://api.anthropic.com/v1/organizations/usage_report/messages?\
starting_at=2025-01-01T00:00:00Z&\
ending_at=2025-01-08T00:00:00Z&\
group_by[]=model&\
bucket_width=1d" \
  -H "anthropic-version: 2026-10-21" \
  -H "x-api-key: $ANTHROPIC_ADMIN_KEY"
```

For several dimensions, write `group_by[]` again, once for each. As an example, `group_by[]=inference_geo&group_by[]=model` groups by both `inference_geo`, the data residency dimension, and model. `$ANTHROPIC_ADMIN_KEY` holds your Admin API key.